**Closing `tool_result` blocks built. What's left in teardown?**

Three steps remain in `end_running_calls()`, the cleanup function of the Python async tool loop tutorial for the Claude Messages API (`claude-opus-5-6`):

```python
running.clear()
packages.clear()
stop.set()
executor.shutdown(wait=False, cancel_futures=True)
if unsent:
    add_results(unsent)
```

The first two lines empty the bookkeeping: `running` tracks the calls in progress, and `packages` holds each call's package name. The next two stop the background work. Last, `add_results`, the helper that writes results into `messages` as a `user` message, runs only when `unsent` holds something. That list contains the final results the loop never sent plus the `failed` results for stopped calls. If it is empty, the history is left untouched.